**Q: After a run of the computer-use-best-practices demo, where can I review the screenshots and the instructions the model got?**

Use the trajectory viewer, a development UI included with this demo in Anthropic's claude-quickstarts repository. Launch it with:

```bash
python -m streamlit run dev_ui/trajectory_viewer/app.py
```

Choose a run in the sidebar; the `first-run` skill has new users pick the newest one, which is the task they just finished. Expanding the System prompt section shows exactly what the model was told. Scrolling through the turns shows each screenshot inline, which lets the user see what the model saw as it worked through the task.